**Q: A colleague says the Omnicasa plugin for Claude can translate our property ads, and that it waits for approval before saving them. True?**

Your colleague is right on both points. The Omnicasa plugin for Claude includes a skill called `listing-texts`, which handles ad texts and descriptions for properties in Omnicasa, the real estate CRM. It can write a new text, rewrite an existing one or translate it, and it works in three languages: Dutch, French and English. The material for these texts is the property's own data. Saving is a later step, because the skill saves the texts after approval.